After migrating a bakery chain's ordering assistant from Docker Compose to Kubernetes, a developer finds that her saved command for listing background agent jobs points to the wrong path. These jobs are workflow runs from dynamic workflows (in beta) on self-hosted Claude Managed Agents, and the `cma-server` binary for `sched` commands sits in a different place on each platform.

On Kubernetes (use the earlier object names if the server values file sets `earlierNames: true`):

```bash
kubectl -n cma-server exec deployment/cma-server -- /usr/local/bin/cma-server sched -config /etc/cma-server/config.yaml runs
```

On Docker Compose, the path depends on the architecture, `linux_amd64` for `x86_64` and `linux_arm64` for `aarch64`. Run this from the directory that holds `docker-compose.yml`:

```bash
docker compose exec cma-server sh -ec '
  case "$(uname -m)" in x86_64) plat=linux_amd64 ;; aarch64) plat=linux_arm64 ;; esac
  exec "/opt/cma-server/bin/$plat/cma-server" sched -config /etc/cma-server/config.yaml runs'
```